**What does Snowflake think enterprises gain by pairing Claude with its platform? I'm curious whether agents are part of the picture.**

Agents are part of it. In Anthropic's Snowflake case study, Harshal Pimpalkhute, Principal Product Manager for Cortex AI at Snowflake, said: "By combining Claude's reasoning, planning, and problem-solving with Snowflake's platform trusted by over 10,000 organizations worldwide, enterprises can unlock their data's potential with Cortex Agents and large-scale data processing." His comment accompanies Snowflake's stated aim of changing how organizations interact with their data, moving from code-based queries to natural conversations.